Ingrid has just taken over a shared component library and faces some hard calls. One designer wants a novel dropdown for a single page, and an engineer wants to rename a property that dozens of screens depend on. She is looking for rules to decide by.

The design-system skill in Anthropic's Design plugin sets out four principles. The first is consistency over creativity, since the system exists so teams don't reinvent the wheel. The second is flexibility within constraints: components should be composable, not rigid. The third is to document everything, because "if it's not documented, it doesn't exist." The fourth is to version and migrate, because breaking changes need migration paths.

The first principle weighs against the one-off dropdown, and the fourth means that the rename needs a migration path for the affected screens.